**Code execution as an alternative to a custom zoom tool**

Code execution in an agent framework can make a hand-built zoom tool unnecessary. The Claude Cookbook zoom-tool recipe (November 22, 2025) notes that an agent able to run code will typically write its own crop-and-magnify script on demand. The outcome is the same pattern, in which a small image region is cut out and enlarged for a closer read, but the agent serves itself. The recipe describes this as typical behavior, so the tool may not be needed in such setups.